A master's student preparing a seminar talk finds two documents with proofs in her run folder and cannot tell which to cite.

One of them is `DIR/result-so-far.md`, which the siege skill of the math-proof plugin writes to the run directory DIR when the judge raises the goal to a more significant statement after proving the earlier one. The file is meant for a user who stops the run at that point. If it exists when the run ends, the skill has Claude tell the user three things about it. It holds the earlier result as the worker wrote it. It was checked only as far as the goal-change line recorded, which is the notice given when the goal changed and saved in state.md. And proof.md, with its Status section saying what is and is not proved, supersedes it. The student should work from proof.md.